A startup founder has watched Claude help connect her private server, the test call worked, and she asks what to note down and whether this is ready for long-term use.

The `/create-docker-mcp-tunnel` command in the mcp-tunnels plugin (anthropics/claude-plugins-official), which stands up an Anthropic MCP tunnel with Docker Compose, tells Claude how to finish. Claude is to summarize the deployment directory, the routes configured, the tunnel domain and the exact URL at which Claude reaches the server, in the form `https://<subdomain>.<tunnel-domain>/<path>`.

It is also to remind her that the tunnel token is a live secret in `$DIR/.env` (chmod 600, gitignored), where `$DIR` is the deployment directory, `./mcp-tunnel` by default. Because the setup is for local testing, the command has Claude point her to the "Deploy with Docker Compose" or "Deploy with Helm" guides for a hardened or programmatic-access deployment.